**`thread_continue_in_flight` (Claude Messages API)**

`thread_continue_in_flight` is an error code that the Claude Messages API sends with HTTP status 400. It signals that another request is still continuing from the same `previous_message_id`, the field that names the response from which a Thread is continued. The caller can wait for that other request to complete and then continue from its response `id`. Alternatively, the caller can replay the full conversation with this setting:

```
thread: {"type": "create"}
```